People looking for their earlier chats, projects, artifacts, connectors or skills after the change to Claude Cowork will find them unchanged in the app, Anthropic says on its Claude product overview page. The change itself is that Cowork and chat have been brought together inside Claude.ai. Users open the app and continue their work from the point where they left off.